Two tickets reach Ingrid, an administrator at an engineering consultancy. Both come from staff whose Claude link to Microsoft 365 stopped working, one with AADSTS70043 and one with AADSTS53003.

For Claude's Microsoft 365 connector, these codes identify the kind of Microsoft Entra Conditional Access policy involved. AADSTS70043 means a sign-in frequency policy. AADSTS53003 means a policy set to block access, and the Conditional Access tab of the failed sign-in entry says which one.

If the policy enforces sign-in frequency or is based on location, Anthropic recommends excluding its IP ranges from that policy, because the connector's server-side requests come from those addresses. Ingrid should weigh the scope first: the exclusion lifts the policy for all Microsoft 365 connector activity of all members, not only these two. It must not be used on a device compliance policy.